# Cheat sheet: input, navigation and modes in Claude Code 2.1.335

The Claude Code release of December 3, 2026, version 2.1.335, adjusted how people type commands, open files and pick modes.

## Completing arguments

Tab completion was added for the arguments of `/model`, `/effort`, `/mcp`, `/advisor`, `/tui` and `/color`. The Enter key follows one rule there and in the `/plugin` and `/config` menus: it runs what was typed. To run a listed row instead, arrow to that row first.

## Opening a file from the conversation

Click to view was added so that a click on a file path, in a reply or in a tool row, shows the file next to the chat at the line named. All of these must hold:

- Claude Code is in fullscreen and outside VS Code.
- The work is in a git repository.
- The window is at least 110 columns wide.

## Choosing a mode in the VS Code extension

The mode formerly labeled "Edit automatically" took the name "Accept edits", matching Desktop and the terminal. In the extension's new look (the interface controlled by `claudeCode.newLook`), the mode menu was reduced to modes alone, so Effort and Ultracode are found in the model menu and the `/` menu. Plan mode became persistent for sessions you put in it: they come back in plan mode after a reload, after a restart, or when opened from session history.